# Exercise: a footnote printer for Claude API responses in C#

**Problem.** A research tool built on the Claude API C# SDK sends three kinds of citable input: PDFs, custom content documents, and search results supplied as `SearchResultBlockParam` blocks. Write a method that takes one `TextBlock` from a response and prints a footnote for each citation, showing the cited passage and where it came from. The method must survive blocks with no citations.

**Solution.**

```csharp
static void PrintFootnotes(TextBlock text)
{
    foreach (var citation in text.Citations ?? [])
    {
        switch (citation.Value)
        {
            case CitationPageLocation p:
                Console.WriteLine($"{p.CitedText} [p. {p.StartPageNumber}-{p.EndPageNumber}]");
                break;
            case CitationContentBlockLocation b:
                Console.WriteLine($"{b.CitedText} [block {b.StartBlockIndex}-{b.EndBlockIndex}]");
                break;
            case CitationsSearchResultLocation s:
                Console.WriteLine($"{s.CitedText} [{s.Source}]");
                break;
        }
    }
}
```

**Points to check in your own answer.**

1. *Null handling.* `TextBlock.Citations` is null for a block that cites nothing. The `?? []` substitutes an empty collection so the loop does no work.
2. *Unwrapping.* Each entry is a `TextCitation` union, and the concrete location lives in `.Value`. Picker methods are an acceptable alternative to the switch: `TryPickCitationPageLocation`, `TryPickCitationContentBlockLocation` and `TryPickCitationsSearchResultLocation` match the three cases here. The union also offers `TryPickCitationCharLocation` and `TryPickCitationsWebSearchResultLocation`.
3. *PDFs.* They produce `CitationPageLocation`, read through `CitedText`, `StartPageNumber` and `EndPageNumber`.
4. *Custom content documents.* They produce `CitationContentBlockLocation`, read through `CitedText`, `StartBlockIndex` and `EndBlockIndex`.
5. *Search results.* Citations of `search_result` blocks arrive as `CitationsSearchResultLocation`, and the footnote uses its `CitedText` and `Source`.
6. *Spelling.* The search result class and both search-related picker methods have `Citations` in the plural, unlike the page, block and character names.